Seat-based Claude Enterprise plans change what the Usage and Cost Analytics API reports. On these plans, `/v1/organizations/analytics/cost` and `/v1/organizations/analytics/usage` both reflect usage credits only. As a result, the fallback method of dividing cost amounts by token counts may not yield per-token rates. In a cost audit where the rates can't be derived this way and the Pricing page is unavailable, the next step is to ask the user for them.